**What happened on 2026-04-08 in MCP registry governance**

April 8, 2026 (2026-04-08) was the date given to the first version of a charter in the Model Context Protocol (MCP) community. It chartered the group that owns the registry service, the `server.json` schema for describing MCP servers, the registry API specification and the sub-registry ecosystem. That document was the initial charter of the MCP Registry Working Group.